Three short phrases mark the kind of obligation an entry in `TASKS.md` represents: "for [person]" signals a commitment to someone, "due [date]" gives a deadline, and "since [date]" goes on an item that is waiting. Bold titles make the list easy to scan, while sub-bullets carry extra context. These are the conventions Claude is told to follow by the task-management skill in Anthropic's productivity plugin.